Commits that exist on a remote branch but are missing from the local HEAD are the ones a force push would drop. A Claude Code user can see that list before the push happens, whether Claude writes the command as `git push --force` or uses `-f`, `--force-with-lease` or `+ref`. The list is drawn by the Blast Radius mod, a plugin in anthropics/claude-code-playground that holds the Bash call and offers Proceed and Cancel buttons.